**Q:** We replace our KMS keys with brand-new ones every so often. When that day comes, I assume I just choose the new key in my Claude Platform on AWS workspace settings?

**A:** That assumption doesn't hold. With customer-managed encryption keys (CMEK) on Claude Platform on AWS, the AWS KMS key you attach to a workspace stays attached for good. You can neither remove it nor replace it with a different key, so choose one you intend to keep.

A second one-way change comes with the attachment. If Access Transparency is off for the workspace, attaching the key turns it on, and you can't turn Access Transparency off afterwards. Make sure both outcomes are acceptable before you click **Confirm** on the Claude Console's Data retention page.